A news publisher's developer is creating a fresh signing root so that Claude can reach the newsroom's archive search. The generation tool asks which elliptic curve to use and shows a long list, with no hint about which ones the other end supports.

Only three entries on such a list are relevant to an MCP tunnel in Claude Enterprise. When the certificate authority (CA) has an ECDSA key, that key must use a named curve, and the curve must be P-256, P-384, or P-521. For a new CA, use ECDSA P-384.

Picking P-384 also satisfies the key type rule under both certificate options. **Your own CA** allows ECDSA only, with no passphrase. **Your own server certificate** allows ECDSA or RSA of 2,048 bits or larger. The publisher's developer can therefore select P-384 whichever of the two options the team uses.